Notability Learn, the Claude-based study layer in the Notability app, had 220 million of its quiz questions answered by students in the past year, according to Anthropic's customer story on Notability. That works out to about 600,000 a day, and every question came directly from a student's own notes. Over the same period its Smart Notes summaries were viewed more than 1 million times. Roughly 273,000 students answered a study question in April 2026 alone.